**Q: Event contracts and digital assets in the Clear Street Studio connector for Claude: covered?**

Yes. With the Clear Street Studio connector, Claude can look up positions, orders and executions in your Clear Street accounts, and those lookups include event contracts and digital asset orders. The connector's tool list has entries for both, such as `studio-public-api.get_event_contract_order` and `studio-public-api.get_digital_asset_order`. These are lookups only. The Claude marketplace listing describes the connector as read-only, so Claude can show you an existing order or execution but can't place a new order.